**Q: I've been reading through Anthropic's Small Business plugin and I'm curious about the mechanics. When onboarding hooks up a tool via Zapier, what happens step by step, and where does the owner log in?**

The Branch C sample transcript for the `smb-onboard` onboarding skill shows the sequence, using ServiceTrade as the field-service tool. Once the owner, Priya, chooses to connect it, Claude runs a separate skill called `build-connector`. That skill checks the connector directory, confirms there is no native ServiceTrade connector, finds ServiceTrade on Zapier with work-order actions, and sends Priya a link. She clicks the link and signs in on Zapier's page. The transcript marks this stretch as taking about 15 minutes.